Claude for Excel can be manipulated through prompt injection, meaning hidden instructions placed in a file. Testing has identified scenarios in which the Excel add-in, if allowed to act without verification, can be made to extract sensitive information, modify critical data, or perform destructive actions. The add-in asks the user to confirm a risky operation before it runs, and it should be used only with trusted spreadsheets.